**Per call, per launch, per page load: three MCP session scopes**

A single tool call, a whole application run, or one page load could each be the span of a Model Context Protocol (MCP) session in early 2026. The shortest scope, a new session per tool call, was ChatGPT's behavior and had been Claude.ai's until a little earlier. The process-long scope, opened at launch, was the pattern in most desktop and IDE clients, while web clients typically opened a session on each page load. These observations come from SEP-2567, the sessionless MCP proposal created on 2026-03-11.